Five seconds is the test for clarity when `/competitive-brief` evaluates a rival's messaging: a first-time visitor should grasp what the company does in that time. Four other criteria join it, namely differentiation (distinct versus generic positioning), proof (evidence behind claims), consistency across channels, and resonance with real customer pain points. Applied to every competitor, the five form the Messaging Strengths and Vulnerabilities check in the competitive-brief skill of the marketing plugin in Anthropic's knowledge-work-plugins repository.